A `claude_gen_file_...` ID (a tool-generated file) or `claude_artifact_version_...` ID (an artifact version) that returns 404 from the Claude Compliance API can be removed from your queue once its chat is shown to be deleted. The proof is a populated `deleted_at` on the originating chat or a `claude_chat_deleted` activity that names it, and either one means the content is gone. If looking up the chat returns 404 too, apply the fix for the chat-not-found error.